Polling `GET /v1/sessions/{id}/events` in Claude Managed Agents will not reveal the incremental text that a live stream showed during generation. The events behind those live previews exist on the stream alone and never appear in that listing. They are easy to spot by name, since every other event type has the form `{domain}.{action}`, like `agent.tool_use`, while this pair is the single exception and has no dot: `event_start` and `event_delta`.